One end user's third-party credentials need a container before an agent in Claude Managed Agents (beta) can use them. That container's record looks like this:

```json
{
  "type": "vault",
  "id": "vlt_01ABC...",
  "display_name": "Alice",
  "metadata": { "external_user_id": "usr_abc123" },
  "created_at": "2026-03-18T10:00:00Z",
  "updated_at": "2026-03-18T10:00:00Z",
  "archived_at": null
}
```

The optional `metadata` tag here links Alice to an ID in your own user database. This record is a vault, and the Python SDK returns it from the following call:

```python
vault = client.beta.vaults.create(
    display_name="Alice",
    metadata={"external_user_id": "usr_abc123"},
)
```